A price-monitoring service prints an approval question in a terminal before Claude runs a script on a competitor's site. The developer pastes the raw address and script straight into the message, and one day it contains odd characters lifted from the site.

In the beta browser toolset of Anthropic's Python and TypeScript SDKs, the `confirm` callable approves or refuses calls. When it asks a person, it should show the member (action name), the page's URL and the call's input. Both the URL and the input can carry text from the page, so escape every character outside printable ASCII first.

In Python, use `json.dumps(value, ensure_ascii=True, indent=2)`. In TypeScript:

```typescript
const shown = (value: unknown): string =>
  JSON.stringify(value, null, 2).replace(
    /[^\n\x20-\x7e]/g,
    (match) => `\\u${match.charCodeAt(0).toString(16).padStart(4, "0")}`
  );
```

Apply `shown` to `ctx.input` and, when it is defined, `ctx.tabURL` from the `BetaConfirmContext`.